Four jobs fall to the server in a Zoom Cobrowse integration, and the partner-built Zoom plugin in Anthropic's knowledge-work-plugins repository recommends one endpoint for each. Creating a session together with its customer token and PIN goes to `POST /api/customer/start`. Checking a PIN and issuing an agent token is handled by `POST /api/agent/connect`. Ending a session is the job of `POST /api/session/revoke`, while operational visibility comes from `GET /api/session/list`. The plugin's "Two Roles Pattern" guide lists these under the heading "Recommended Endpoint Split".